Rosa runs credit for a building-supplies wholesaler. Contractors ask to buy on account every week, and she wants her AI assistant to help her decide who gets terms and to keep an eye on the customers who already have them. D&B Finance Analytics, a listing in the Claude marketplace, is aimed at this work. Its tagline reads "Commercial credit decisioning and portfolio risk workflows for AI," and it enables AI-powered credit decisioning, portfolio monitoring and risk management workflows using D&B data and analytics.

One condition comes first: D&B Finance Analytics requires a D&B Finance Analytics license. Rosa needs that license in order to use it. The listing offers an "Add to Claude" link, and it directs inquiries to anthropicleads@dnb.com.